A training coordinator at an online bookstore wants new hires to have nearly the same access as experienced staff, minus a few abilities. He asks a developer whether the existing setup can be copied and then trimmed.

The Zoom Contact Center API has an operation for each step, both in its Roles tag. The endpoint inventory in the Zoom plugin for Claude (anthropics/knowledge-work-plugins) lists them:

```
POST   /contact_center/roles/duplicate
DELETE /contact_center/roles/{roleId}/privileges
```

The POST duplicates a role, and its operation ID is `Duplicatearole`. Its path contains no role ID. The DELETE removes role privileges, under the operation ID `Deleteroleprivileges`, and names the role through `{roleId}`. The `/privileges` ending is essential, since `DELETE /contact_center/roles/{roleId}` is `deleteRole`, which deletes the role itself. Exact scopes for each operation appear on its Zoom API Hub operation page.